**First command for a Rust project that will connect our bucket?**

*Starting from an empty Cargo project. The goal is a small tool that sets up Enterprise Frontier Safeguards customer-owned storage on Google Cloud Storage. What do I add?*

Add the Anthropic Rust SDK with its `admin` feature:

```bash
cargo add anthropic --features admin
```

That feature turns on the SDK's Admin API methods, which your program needs to send the storage setup requests. Enterprise Frontier Safeguards is in beta.

Before running the tool, put an access token with the `org:admin` scope in `ANTHROPIC_AUTH_TOKEN`, from an account with the admin role, and unset `ANTHROPIC_API_KEY`, since the SDK sends the API key when both are set. On workspace requests that set `inference_data_privacy`, pass `efs-2026-10-01` to the SDK yourself.